**I resend the same long prompt on every Claude API call. A 2024 tutorial says there's a beta for reusing it. Is that still beta-only?**

The feature is prompt caching, which caches prompt content so that later requests can reuse it. The tutorial is out of date about its status. Prompt caching arrived in the Claude API as a beta on August 14, 2024, and since December 17, 2024 it has been available without a beta header. Anthropic's stated gains are latency reduced by up to 80 percent and costs reduced by up to 90 percent. Both numbers are upper bounds. The price of a cache read differs by model, so work out your savings for the model you call.